Asked to sum up in one line why her company might want a data provider, a business development director finds that her draft sounds like the target's own website.

The tear-sheet skill in the S&P Global plugin, in Anthropic's financial-services repository, addresses this with the "Strategic Relevance" line, which is unique to its Corp Dev (corporate development) version. It is one sentence, synthesized from data, on why the target is attractive to an acquirer. The skill says to write from a neutral analytical perspective rather than in the target's marketing language, framing what an acquirer gets rather than what the target is.

Its good example: "Dominant position in commodity price benchmarks with regulatory moat and 70%+ gross margins — a capital-light, high-barrier data asset." Its bad example, which it calls a press release: "The world's leading provider of financial data and analytics."